**`desktop_local_policy_check_failed` doesn't name the device**

`desktop_local_policy_check_failed`, the collector event that Claude Desktop sends when Claude Code managed settings on a computer lack a limit from the organization's policy, carries no device name. It does carry user attribution attributes. An administrator who needs to locate the affected computer identifies the user from those attributes and then asks that person which device is involved.